**For our Claude pilot I was going to begin with something very specialized for the fundraising team, since that seems most impressive. Good first use case?**

Anthropic recommends the opposite order. In the Activation phase of a Claude for nonprofits rollout, the phase for first users and early wins, admins are advised to select use cases strategically: start with a horizontal productivity win, then add department-specific cases. Horizontal here means a use that cuts across teams instead of belonging to a single department. Your fundraising idea still fits the plan, as one of the department-specific use cases that you layer on after that first broad win.